**Q: Can a header cause a 404? One flagged message on Claude Platform won't load, and it isn't expired.**

It can. On Claude Platform, a Safety Cases API message read (a request to read a flagged message) may return a lasting 404 when the `anthropic-user-profile-id` header doesn't match the message. Verify the value you send in that header.

There's a second possibility tied to user profiles: you sent the message with a user profile, and your credential can't read such messages.

Before settling on either, check the request against the limits on message reads and retry later, as a 404 on some reads can be temporary. The message could also be unflagged by now, or absent from all of your Safety Cases.